# Questions and answers about Compliance API credentials

**How many key types does the Compliance API use?**
Two, and the Claude product your organization uses decides between them. Organization admins make Console Admin API keys in the Claude Console. Primary owners and organization owners make Compliance Access Keys in claude.ai.

**What does a Compliance Access Key reach?**
This `sk-ant-api01-...` key, created under **Organization settings** > **API** in claude.ai, works everywhere in the Compliance API apart from parts of the Safety Cases API. Its uses include users, organization metadata and settings, the Activity Feed, chats, files, projects, and sessions in apps such as Claude Code and Cowork.

**How sensitive are its user-data scopes?**
`read:compliance_user_data` exposes all chats, files, projects and session transcripts across the organizations the key covers, even material unseen by the primary owner. `delete:compliance_user_data` permits removing chats, files, projects and code artifacts permanently.

**Which key reads a flagged message?**
None does. Use an access token for that.

**Does every organization create a key?**
No. A Claude Models on Google Cloud (Anthropic managed) organization creates neither type. Someone with `roles/claude.admin` opens the Claude Console from the Google Cloud console and turns on the **Compliance API** toggle. The Activity Feed is then read with Google Cloud credentials at the base URL without the workspace, followed by `/v1/compliance/activities`.

**Can accepting terms enable the API?**
Yes. Acceptance of the Enterprise Frontier Safeguards (EFS) and Enterprise Data Controls terms turns it on, and linked Console organizations (those under a Claude Enterprise parent) that accepted them skip the standard steps. Linked Console organizations without EFS have no Console switch, and they ask whoever manages the parent or contact their account team.